**If someone passes a bad environment name to the sample validated build command, it just prints "INVALID" and leaves it there, right?**

No, it asks for more than that. The `build-env.md` example command in the plugin-dev command-development skill for Claude Code checks its environment argument, its build script and its configuration file, and it includes instructions for Claude when those validations fail:

```markdown
If validations fail:
- Explain which validation failed
- Provide expected values/locations
- Suggest corrective actions
- Document troubleshooting steps
```

Claude is told to identify the failed validation, give the expected values or locations, suggest how to correct the problem and write out troubleshooting steps. The example illustrates graceful failure handling with helpful error messages, and both appear among its listed key features, alongside input validation, resource existence checks and error handling.